**Measuring a request on two platforms**

Aiko's team summarises long meeting transcripts with Claude and estimates their size by dividing the character count by a guessed number. The estimates are often off. One of their Python services calls the Claude API directly, and another goes through Google Vertex.

What they need is token counting, which measures a message in tokens instead of guessing from characters. The Anthropic Python SDK added message token counting in version 0.38.0 (2024-11-01). The Vertex client, the part of the SDK that works with Google Vertex, gained token counting separately in version 0.41.0 (2024-12-17).

Both services run 0.40.0. That is recent enough for message token counting but predates the Vertex addition. The Vertex service has to move to at least 0.41.0 before the team can drop the guessed ratio there.